A help-desk bot at a hospital supply firm has to answer the question "is Claude set up in this channel?" Its author currently downloads every page of configured channels and searches through them for a match.

One request is enough. The beta Claude Tag List Slack Channels endpoint of the Claude API accepts an optional `slack_channel_id` alongside the required `slack_workspace_id`:

```bash
curl -G https://api.anthropic.com/v1/organizations/claude_tag/slack_channels \
    -H 'anthropic-version: 2026-10-21' \
    -H 'anthropic-beta: experimental-claude-tag-2026-10-21' \
    -H "Authorization: Bearer $ANTHROPIC_API_KEY" \
    -d 'slack_workspace_id=T0123ABCD' \
    -d 'slack_channel_id=C0456EFGH'
```

The response's `data` array then holds that channel alone, or is empty when the channel is not set up, so the bot only has to check whether the array has an entry. In this lookup the `limit` and `page` parameters are ignored, which lets the author drop the paging loop. Both values are Slack's own identifiers.